**Q: What are agentic coding tools actually used for?**

Anthropic's guide on scaling agentic coding across an organization gives four examples of what these tools, AI systems that work as autonomous coding agents, can do. The first is modernizing legacy codebases. The second is accelerating onboarding for new engineers. Automating incident response is the third, and the fourth is enabling non-technical contributors such as product managers and designers. The guide does not present the list as complete: it says these use cases "only scratch the surface of what's possible" and points readers to Anthropic's article on how Anthropic teams use Claude Code for more use cases and examples.